**Q: We've just got a near-final purchase agreement. How does the corporate-legal closing-checklist skill build the first version of the checklist, and does it need the signed copy?**

A near-final draft works, as does the signed agreement. Mode 1 of the closing-checklist skill, in the corporate-legal plugin of Anthropic's claude-for-legal repository, initializes the checklist from the purchase agreement by extracting three kinds of item: every condition precedent, every closing deliverable (from the closing deliverables schedule or corresponding section), and every covenant with a pre-closing deadline. Each one becomes a checklist item cited to its agreement section, such as "Purchase Agreement §7.1(a)". Conditions precedent sit in different places in different agreements, so the skill tells Claude to read the actual section headings to find them.